**Can I count on a credit token for every refused Claude request, including batch jobs?**

*I'm designing retry logic and planned to treat the token as always present.*

Treat it as optional; batch requests never get one. In the fallback credit beta, `stop_details.fallback_credit_token` has a value only when every condition below is met:

- The model supports fallback credit.
- The request read cached tokens or produced output that another model can continue.
- Any extra conditions for the refusal's category are satisfied.
- The request is outside a batch.
- The refusal doesn't follow a tool call that failed to match your schema.
- `resumption` isn't turned on. If it is, resume on another model instead.

When one condition fails, both the token and `fallback_has_prefill_claim` come back as `null`.